# Following one route name through an MCP tunnel deployment

An MCP tunnel in Claude Enterprise connects Claude to MCP servers in your network. The tunnel stack on a Docker Compose host includes a proxy (`mcp-proxy`) and a tunnel client. A route pairs a name with a server's internal URL, and the stack needs at least one. This example follows a route called `build-info` to every place where its name appears.

**First stop: the proxy.** The name is valid because it uses only lowercase letters, digits, and hyphens. In `config/mcp-proxy.yaml` it maps to a URL of the form `scheme://host:port`, with no path:

```yaml
routes:
  build-info: http://10.4.1.20:8080
```

An `https://` URL would also need `include_system_cas` or a mounted `ca_file` from the proxy settings.

**Second stop: the client.** `config/tunnel-client.yaml` lists the same route by name only:

```yaml
relay:
  tunnel_id: ${TUNNEL_ID}
  token_file: /etc/tunnel-client/connect-token
proxy:
  url: http://mcp-proxy:8080
  allow_non_loopback: true
drain_timeout: 60s
servers:
  - name: build-info
```

The entry replaces the sample `docs` and `search` names. `${TUNNEL_ID}` stays as literal text, and `chmod 644 config/*.yaml` follows once both files exist.

**Third stop: the certificate.** If you issue the proxy's server certificate yourself, it must cover the route. With `abc123.tunnel.anthropic.com` as the domain on the tunnel's page, the route's hostname is `build-info.abc123.tunnel.anthropic.com`. The certificate names either each route's hostname in that way or the wildcard `*.abc123.tunnel.anthropic.com`.

**Fourth stop: other installs.** Another install of the same tunnel uses the same routes, so `build-info` appears in both of its config files too.